**What is the Remember plugin for Claude Code?**

Remember is a plugin listed on the Claude marketplace that gives Claude Code continuous memory. It does this by extracting your conversations, summarizing them and compressing them into tiered daily logs. "Tiered" means the logs are kept in layers: summaries go into daily buffers, and daily consolidation later organizes them into 7-day "recent" files and older "archive" files. When you open a new session, the plugin reloads relevant context from that memory, so Claude has a record of your earlier work.